Removing just the archived chat or cloud session left behind by **Move to project** doesn't affect the Claude Code project: the thread and its files remain. Going the other way usually removes both. The archived original normally disappears when you delete the project itself or pick **Delete** from the thread's menu. Because that isn't guaranteed, check your archive and remove the original from there if it survived. This applies to Projects, currently a public beta feature.